**Q: For a total "sends" figure in a Common Room manager report, I assume Claude adds the sequence sends and the CRM exports together?**

It is told not to. The Common Room plugin's manager-report skill instructs Claude never to add sequence numbers and CRM numbers together, and to report sequence sends unless the manager asks for something else. The skill notes that a workflow often sends one contact to several destinations, for example an Outreach sequence and a Salesforce export. Sequence destinations have names of the form `addTo…Sequence`, while `exportTo…` and `create…Prospect` destinations create CRM records.